**Q: We read `relationship` from user profiles through the Anthropic Go SDK. It's missing after an update. Was it dropped, and what else moved around then?**

Yes, it was dropped. Version 1.69.0 of anthropic-sdk-go (2026-09-01) removed `relationship` from beta user profiles in favor of `access_type`, so switch to that field. The same release added `external_user_onboarded_at`.

Two more September releases extended user profiles. Version 1.72.0 (2026-09-10) added the `user-profiles-2026-09-04` beta value and the `external_user_details` field. Version 1.73.0 (2026-09-15) added a `workspace_id` parameter to the user profiles methods. To use all of these additions together, you need 1.73.0 or later.